**Q: Two rules in the same agent proxy profile match one request, with priority 10 and priority 50. I figured the bigger number wins. Right?**

It's the reverse. In the Compliance API's `ccr_agent_proxy_rule_created` activity (returned by `GET /v1/compliance/activities`), `priority` is a number that sets where the rule is evaluated among the profile's rules. A lower number is evaluated first, and the first matching rule decides the request. An agent proxy rule determines what happens to a session's outbound requests that match it, so with both of your rules enforced, the priority 10 rule is reached first and settles the outcome. When comparing priorities from the feed, group the activities by `profile_id`, since the ordering applies among the rules of one profile.